**Reaching Vertex US multi-region and EU from Java**

Two Vertex locations became available to Java developers within two days in April 2026. The US multi-region endpoint came first, on 2026-04-07, alongside support for claude-mythos-preview, in release 2.21.0 of the Anthropic Java SDK. The EU region followed on 2026-04-09, and the release that delivered it was 2.24.0.